A platform lead named Tomasz is asked to give his team a shared starting point for building Model Context Protocol (MCP) servers with their coding agents. He has begun drafting his own instruction files and wonders whether a ready-made set already exists.

One does. The `mcp-server-dev` plugin is a reference set of agent skills for MCP development, where an agent skill is a portable instruction set that gives a coding assistant domain knowledge. The plugin lives in the `anthropics/claude-plugins-official` repository on GitHub, under `plugins/mcp-server-dev`. It contains three skills that compose with one another:

- `build-mcp-server`, the entry point
- `build-mcp-app`, which adds interactive UI widgets rendered inline in chat
- `build-mcpb`, which packages a local stdio server with its runtime

Tomasz can point his team at this plugin and stop writing the files from scratch.